A homework-help site has an operations dashboard whose role can read nearly everything through `aws-external-anthropic:Get*` and `List*`. A new tab that shows compliance review cases is denied, although it sends only `GET` requests.

On Claude Platform on AWS, IAM wildcards match action names, and the compliance review read actions start with `Reveal`. Neither wildcard reaches them:

| Route | IAM action |
| --- | --- |
| `GET /v1/compliance/review/cases` | `RevealAccountComplianceReviewCases` |
| `GET /v1/compliance/review/cases/{id}` | `RevealAccountComplianceReviewCases` |
| `GET /v1/compliance/review/notices` | `RevealAccountComplianceReviewNotices` |
| `GET /v1/compliance/review/items/{id}` | `RevealAccountComplianceReviewItem` |

The tab needs `aws-external-anthropic:RevealAccountComplianceReviewCases`, which covers both the case list and a single case. Notices and items each need their own action if the dashboard displays them later. The item action is singular, while the other two are plural.